Deleting new projects experience projects across any organization under a parent organization, through the Claude Compliance API, depends on where and when the key was made. That reach belongs to keys created at admin.claude.com and to most older keys that work across all organizations. Deletion confined to the organization of creation is the behavior of a Compliance Access Key made in claude.ai after June 2026.